**Getting a fixed, flexible or default loop in Claude Code**

For a prompt that repeats on a fixed schedule in an open Claude Code session, give both a time and a task: `/loop 5m check the deploy`. To let Claude decide how long to wait on each iteration, leave out the time: `/loop check the deploy`. To run default instructions, leave out the task, with or without an interval; a bare `/loop` then uses your `loop.md` when you have one and the built-in maintenance prompt otherwise. All three behaviors come from the bundled `/loop` skill.